**Q: My impression is that projects take up more of the Zoom Whiteboard API than any other area. Is that so, and what are the core project calls?**

That's correct. Project is the largest tag in the Zoom Whiteboard API, with 12 of its 32 operations, according to the Whiteboard reference in the partner-built Zoom plugin for Claude. Six of them handle projects themselves:

```
GET    /whiteboards/projects
POST   /whiteboards/projects
GET    /whiteboards/projects/{projectId}
PATCH  /whiteboards/projects/{projectId}
DELETE /whiteboards/projects/{projectId}
GET    /whiteboards/projects/{projectId}/subprojects
```

On `/whiteboards/projects`, GET lists all projects and POST creates one. With a `{projectId}`, GET retrieves the project, PATCH updates its basic information and DELETE deletes it. The `/subprojects` path lists subprojects.